**Q: Zoom Marketplace settings for a per-user SaaS integration? App type, redirect, scopes.**

The SaaS OAuth guide in the partner-built Zoom plugin, found in Anthropic's knowledge-work-plugins repository, configures the app in Zoom Marketplace with three settings for its meeting scheduling example:

- App Type: OAuth
- Redirect URL: the app's callback route, shown as `https://yourapp.com/oauth/callback`
- Required scopes: `meeting:write`, `meeting:read` and `user:read`

The redirect URL is an example, so a real app substitutes its own callback address. For more on this flow, the guide points to `oauth/concepts/oauth-flows.md#user-authorization-oauth` in the plugin's `oauth` skill.